**Q: I saw `confirm:nextField` in my Claude Code keybindings. I assume it jumps to the next input in a form?**

The name suggests that, but its job is different. `confirm:nextField` turns fast mode on or off in the dialog that `/fast` opens. It belongs to the `Confirmation` context, the group of bindings for permission and confirmation dialogs, and its default key is Tab. With the `/fast` dialog on screen, pressing Tab flips fast mode.

To add a different key for that switch, map it to `confirm:nextField` inside a `"context": "Confirmation"` block of `~/.claude/keybindings.json`. The action is separate from `chat:fastMode`, which toggles fast mode from the `Chat` context and defaults to Meta+O.